Moving web search or web fetch from the Messages API to Claude Managed Agents changes where the configuration lives: it is no longer sent with each request and is instead set a single time on the agent. The filter names carry over unchanged as `allowed_domains` and `blocked_domains`. During migration, trim any list longer than 64 domains, strip paths from fetch entries, and drop `cache_control`, `citations` and `max_uses`, which have no place on these tools. The destination is the `web_search` and `web_fetch` entries in the `configs` array of `agent_toolset_20260401`.